`expires_at` takes one of two forms on a Claude Files API file object. It is an RFC 3339 timestamp when the upload included the `expires_in_seconds` form field. It is `null` when the upload left that field out, and such a file persists until you remove it with `DELETE /v1/files/{file_id}`. The field is returned only on requests that omit the `files-api-2025-04-14` beta header; with that header, file objects don't contain it.